Yusuf's translation-agency agent runs long enough to need summarizing, and it gains a glossary tool midway. He wonders whether the tool survives the summary.

In the Anthropic Ruby SDK's beta tool runner, `#compact_before_next_turn` (beta `compact-2026-09-04`) replaces the messages with a summary, and `#add_tools` / `#remove_tools` (beta `inline-tools-2026-09-15`) change tools mid-conversation. A change made on the same turn as the compaction call goes out with the compaction request, unless that turn ends the run, and the added or removed tools stay that way for the runner afterward.

```ruby
runner.add_tools(glossary)
runner.compact_before_next_turn
```

In rare cases a compaction response comes back without `tool_changes` although the summarized messages added or removed tools. The model (`claude-sonnet-5-6` in Yusuf's run) then goes back to the tools in `tools:`, and the runner doesn't detect it. Calling `runner.add_tools(glossary)` again after that compaction restores the change; removals are restored with `#remove_tools`.